**Connect workload**, a button on the Workload identity page of the Claude Console (`platform.claude.com/keys/workload-identity`), opens the wizard that sets up Workload Identity Federation, in which a workload trades an externally issued token for a short-lived Anthropic access token. For an Azure workload running under a managed identity, select the **Microsoft Entra** tile. The wizard then creates three resources: a federation issuer for the Entra tenant, a service account, and a federation rule that matches the token's claims. The Admin API accepts the same values as an alternative to the wizard.